Enterprise Managed Auth has an auto-connect capability that doesn't work through an MCP tunnel in Claude Enterprise. The consequence for OAuth sign-in is that each member signs in to the MCP server individually. An organization that puts an OAuth MCP server behind a tunnel should plan for every member to complete that sign-in.